Eight tools for developer documentation appear on one plugin page in the Claude marketplace. Three have names ending in search: `developer-documentation___api_search`, `developer-documentation___docs_search` and `developer-documentation___support_search`. Two have names starting with get after the prefix: `developer-documentation___get_operation` and `developer-documentation___get_schema`. The other three are `developer-documentation___docs_fetch`, `developer-documentation___guide` and `developer-documentation___list_operations`. All eight belong to the Checkout.com MCP, the integration offered through the Checkout.com plugin.